The Ketryx listing in the Claude marketplace on claude.com, described there as a way to search and explore regulated software lifecycle data, names nine tools under its "Tools" heading. In the order shown on the page, they are:

```
find_projects
find_versions
get_kql_filter_context
list_configuration_items
resolve_references
get_item_records
get_items_change_history
hybrid_search_items
get_project_settings
```

The listing gives these names without a separate description for each tool.